The suffixes `_start`, `_ongoing` and `_end` on the `span.outcome_evaluation` event names mark the stages of one grading pass in Claude Managed Agents (beta). An outcome is a task with a rubric, and a separate grader scores each iteration of the agent's work against that rubric. `span.outcome_evaluation_start` fires when the grader begins scoring an iteration. `span.outcome_evaluation_ongoing` follows as a heartbeat for as long as the grader is running. `span.outcome_evaluation_end` arrives when the grader has finished that iteration, and its `result` field determines what happens next.